An orchestra marks its season-planning documents with Microsoft Purview sensitivity labels. A developer is building a catalog of the files that staff share with Claude and wants a label column, which so far means matching filenames against a separate export.

The Compliance API began exposing these labels, also called MIP labels, on December 9, 2026, in beta for Claude Enterprise organizations. They appear in more than one place. The Activity Feed shows the labels of files that members upload to a chat or a project. The file metadata and chat messages endpoints can also return the labels of files in chats.

For a catalog that covers both chats and projects, the developer reads the Activity Feed. For a file in a particular chat, the file metadata or chat messages endpoint can provide the label.